A high-risk session is what Claude Managed Agents risk detection reports in the example of a support triage agent. The agent's session is rated high-risk because the agent followed instructions hidden in a ticket. For that case, the fix is to turn off the tools that the agent doesn't need, which an administrator does through **Open agent** or by sending a prompt to Claude Code from **Fix with Claude Code**.